**The breaking change in Claude Opus 5's thinking setting**

Claude Opus 5 arrived on July 24, 2026, with a breaking change relative to Claude Opus 4.8. Thinking is on by default in Claude Opus 5, and this setting disables it:

```
thinking: {"type": "disabled"}
```

The setting is accepted when effort, the model's main steering control, is `low`, `medium` or `high`. Combined with effort `xhigh` or `max`, it made the API return a 400 error, so code carried over from Claude Opus 4.8 needed a check for that pairing.